# How to lay out a ledger-card page for the Small Business plugin

Skills in Anthropic's Small Business plugin share one layout for their HTML artifacts. The style guide, `small-business/shared/artifact-style.md`, calls it the ledger-card pattern.

**Step 1: Set up the container.** Use `.page`, a centered flex column no wider than 840px. Space panels with the container's `gap` of 1.25rem, not with margins on the panels.

**Step 2: Put content in panels.** A panel is a `--paper-raised` surface resting on the `--paper` background, with a one-pixel `--line` border. The 6px radius is slight and deliberate; do not apply `rounded-lg` everywhere by default.

```css
.panel {
  background: var(--paper-raised);
  border: 1px solid var(--line);
  border-radius: 6px;
  padding: 1.5rem;
}
.page {
  display: flex;
  flex-direction: column;
  gap: 1.25rem;
  max-width: 840px;
  margin: 0 auto;
  padding: 2rem 1.5rem;
}
```

**Step 3: Open with the standard header.** In `.page-header`, give the business name (the plugin name when none is known yet), the job of the page in a single line, and when it was generated. Leave out heroes and illustrations.

**Step 4: Mark state with status pills.** These are small stamp-like tags, rectangular with a 3px radius, and not rounded pill-shaped badges. The text is uppercase, weight 600, in `--text-xs` body font with `letter-spacing: 0.04em`. Only semantic colors are allowed, each shown as text on its matching `-soft` background.

```html
<span class="status status--good">On track</span>
<span class="status status--warn">Review</span>
<span class="status status--critical">Overdue</span>
```

**Step 5: Contain wide tables.** Give each one its own `overflow-x: auto` wrapper so that the page itself never scrolls sideways.